"Why does it stop only sometimes?" asks a developer at a regional newspaper, whose research agent gathers background for reporters. She set one tool to need sign-off, yet other calls also end up waiting, and her listener misses a few of them.

Claude Managed Agents (beta) has two routes to the `ask` outcome, in which a tool call waits for your approval. The `always_ask` permission policy holds every call. The `auto` policy, where the server evaluates each call, holds one when the server reaches no determination. In the Claude API, MCP toolsets default to `always_ask`, which is another source of pauses.

When a call evaluates to `ask`, the session emits an `agent.tool_use`, `agent.mcp_tool_use`, or `agent.custom_tool_use` event, matching the agent toolset, MCP toolsets and custom tools. Her listener should watch all three event types and pick out those whose `evaluated_permission` is `"ask"`.